Setting direction is the person's job; planning, writing code, running tests, and opening pull requests are the tool's. That is how Anthropic's product page divides the labor between a user, cast as architect and orchestrator, and Claude Code. After the user describes the goal, several tasks can proceed at once, and when progress depends on a choice only the user can make, Claude Code can bring that decision to them.